**Reusing the work account already on the PC**

Staff at an insurance brokerage have already added their Microsoft work accounts to Windows. Rafael, who manages the Microsoft Entra ID tenant, sees no reason for them to sign in a second time in a browser just to use the policy lookup connector in Claude Desktop.

**Auto-connect** (`oauth.autoConnect`) fits. In Claude Desktop 20.10192.0 or later, it signs Windows users in to a managed MCP server set to **Bring your own client** without a click. For Microsoft Entra ID, Rafael enters his tenant's ID in **Tenant ID**, which makes **Sign-in flow** appear, and sets that to the OS identity broker, listed as **OS identity broker (WAM / Company Portal)**. He also fills in **Client ID** and **Scope**, which the entry needs in order to load.

Claude Desktop then signs in with the work account that each user added to Windows. Users on macOS and Linux still click.